To reach the appearance options in the refreshed look on Claude for iOS, begin with the side menu. The way into Settings from there is the gear, or your initials or photo. Once Settings is open, the entry to tap is "Appearance." Anyone who doesn't see that entry can find "Response font," which sets the typeface of Claude's responses, directly on the main Settings list.